**Which header does `check-gateway` put the token in if I pass no extra flags?**

It uses `Authorization`. In self-hosted Claude Managed Agents, `cma-server check-gateway` sends valid and invalid agent tokens (short-lived JWTs that name an agent) to an MCP gateway, and every run covers a single header. To test `Agent-Identity-Token`, the header used by MCP server entries that have an `agent_token_header` field, add `-agent-token-header`:

```bash
./cma-server check-gateway -config check-gateway.yaml -agent agent_011CYm1BLqPXpQRk5khsSXrs \
  -url https://mcp-gateway.example.com/tickets -agent-token-header
```

Here `check-gateway.yaml` is the command's own settings file, and `-agent` is the ID of an agent that the gateway allows. Checking both headers takes two runs, one with the flag and one without it.